Create once, reference by ID: that rule governs agents in Claude Managed Agents. After creation an agent persists, which means a PHP application has no reason to build a fresh one each time a user asks for something. The application instead records the ID from its single creation call and hands that same ID to `$client->beta->sessions->create` whenever it needs a new session. The method that produces the ID, and that stays out of the code handling each request, is `$client->beta->agents->create`.